**I like strict parsing, so I was going to throw on any unrecognized `type` in review items. Any reason not to?**

Yes: that parser would fail when a new type appears. Review items from the Claude API's beta Compliance API endpoint `GET /v1/compliance/review/items/{item_id}` have six places where new types can show up:

- `actor`
- the federated actor's `provider`
- `details`
- `content`
- `content_unavailable_reason`
- `read_reason`

Handle the types you know, such as `user_actor`, `aws`, `message`, `create_message`, `not_captured` and `safeguards_review`, and add a fallback branch that accepts anything else in those fields. The top-level `type` is different, since it is always `compliance_review_item`.